Organization instructions are custom instructions that owners on Claude Team and Enterprise plans write once for their whole organization. Claude follows them in three products: chat, Claude Cowork, and Claude Code. The feature doesn't extend to Claude for Excel, Claude for PowerPoint, Claude for Word, or Claude for Outlook, so an instruction saved by an owner has no effect on work done in those four products.